**How to pair a Slack workspace with Claude Tag**

Claude Tag (Claude in Slack channels, on Team and Enterprise plans) is linked to a workspace through a pairing code, a one-time string that Slack hands over to the Claude organization. The Slack steps need a Slack workspace admin, and the Claude steps need the organization's Owner.

1. **Install the app.** Open the Slack Marketplace listing at claude.com/claude-for-slack, click **Add to Slack**, and approve the permissions. Most workspaces let only an admin do this. Slack Enterprise Grid needs two Slack actions to install.

2. **Request the code.** In any channel, invite Claude, then send the connect command as a new message containing nothing else:

   ```text
   /invite @Claude
   ```

   ```text
   @Claude connect
   ```

   Claude's reply with the code is visible only to the sender. A workspace admin or Grid org admin gets the code, while anyone else receives a message saying who to ask. If the invite was skipped, Slack reports that Claude isn't in the channel and offers an **Add Them** button. Click it and resend `@Claude connect`.

3. **Paste the code promptly.** It works once and expires 15 minutes after it's issued. At `claude.ai/admin-settings/claude-tag`, enter it in the **Paste the pairing code** field. An accepted code produces **Connected to** and the workspace name under the field.

4. **Click Pair workspace.** The page moves on to the next step that applies to the organization.

From the moment of connection, Claude usage in that workspace is billed to the Claude organization that redeemed the code.

When the Owner isn't the Slack admin, the Owner should send the install request early, since app approval can take time, and agree on a time when both are online.